**How the ai-governance-legal cold-start interview treats regulatory regimes**

`/ai-governance-legal:cold-start-interview` is the setup skill for the AI Governance plugin in Anthropic's claude-for-legal repository, and part of its job is learning which regulations actually apply to the user's company. It tells Claude not to assume that any specific AI regulatory regime applies. The skill observes that companies often get told they "should probably care" about a given regime. Before such a regime is treated as in scope, Claude is to research whether it actually reaches the company, looking at jurisdictional nexus, threshold and system category.